**Effort**

Effort is the Claude Platform feature that controls how many tokens Claude spends on a response. It sets a trade between two things a developer may want: thoroughness on one side and token efficiency on the other. A developer uses effort to choose where between those two Claude's response should fall.